Protein folding predictions in a biotech lab's assistant take many minutes. The developer keeps each conversation on a thread, and most finished predictions bounce back with a 404 error when the app tries to deliver them.

Message threads on the Claude Messages API are short-lived. An async tool call that runs for minutes can outlive its thread, and the request that carries the late result (the result sent after the call's first answer) then returns a 404 error. An occasional failure can be recovered by replaying the conversation in a new create request. When the error would hit most late results, as it does in this lab, send the conversation without `thread` instead. The same choice applies in a second case: if a call is still running at a `compaction` block, the conversation goes without `thread`.